**Q: Lesson 4 exercise in AI Fluency for Educators: what do I make, and must I do all of it?**

You create one or more of four materials, so completing all four isn't required. The options in this Claude Academy exercise are:

1. a lecture slide deck
2. a study/revision guide
3. an interactive in-class exercise
4. a knowledge check quiz

Whichever you pick, the work follows the same three stages: setting up the task, creating and refining, and a final check. The details differ by material. A quiz's final check verifies that all answers are correct, for instance, while the in-class exercise's final check tests the instructions for clarity and plans for contingencies.